When Claude is accessed through certain Marketplace Platforms, for example Claude in Microsoft Foundry or Claude Platform on AWS, the invoice is not expressed per million tokens. It counts units worth a fixed $0.01 USD each, so every $1.00 USD of fees owed after discounts appears as one hundred units. That unit is the Claude Consumption Unit, abbreviated CCU, and marketplace invoicing is its only use.